**Q: I'm new to the HubSpot CRM API. Once a record exists, which calls do I use to fetch just that one and then change a field on it?**

A single record lives at `/crm/v3/objects/{type}/{id}`, and the HTTP method decides what happens. As the hubspot-api skill's reference in Anthropic's claude-tag-plugins repository lists them, `GET` reads the record and takes the params `properties`, `propertiesWithHistory`, `associations`, `archived` and `idProperty`. `PATCH` updates the record: its body is `{properties}`, and it accepts the param `idProperty`.

```
GET   /crm/v3/objects/{type}/{id}
PATCH /crm/v3/objects/{type}/{id}     body: {properties}
```

Replace `{type}` with an object type such as `contacts` or `deals`, and `{id}` with the record's identifier.